**Q: Which handle do I add to get Claude Tag into a channel? I figured it would be named after the product.**

The product is called Claude Tag, but you add it to a channel as @Claude. Getting started means adding @Claude to the channel and seeing what it can read there. Once it's in your team's channel and the tracker is connected, you can set up a routine, which is work Claude runs on a schedule. One example is a weekly status digest built from the channel's threads and the tickets and pull requests linked in them.